**Q: Since Bedrock lacks Claude's web search tool, I figured tool search is missing there too. Correct?**

No, the two differ despite the similar names. Web search isn't supported on Amazon Bedrock, but tool search, another server-side tool, is generally available on all five platforms: the Claude API, Claude Platform on AWS, Bedrock, Google Cloud Vertex AI and Microsoft Foundry.

Bedrock does attach a condition. On its `bedrock-runtime` endpoint, tool search works through the InvokeModel API only and not through Converse. Before you add it, look at which of the two APIs your code calls on that endpoint, and send the requests that use tool search through InvokeModel.